**What a sandboxed Claude Code needs to look at on a Mac**

Four folders need only their owner and permissions visible to Claude Code when a corporate launcher sandboxes Claude Desktop on 3P Code sessions on macOS: `/`, `/Library`, `/Library/Application Support`, and `/Library/Managed Preferences`. Other locations must be readable: `/Library/Application Support/ClaudeCode/`, the file `com.anthropic.claudecode.plist` under `/Library/Managed Preferences/`, `~/Library/Caches/claude-hostloop-plugins/`, `~/Library/Application Support/Claude-3p/local-agent-mode-sessions/`, `/etc/hosts`, and the certificate files. Together they form the minimum read access that the launcher's sandbox, such as a `sandbox-exec` profile, has to grant.